`approve_claim`, `deny_claim`, `route_to_supervisor` and `refer_to_siu` are the four terminal verdicts of the Acme Insurance claims adjuster agent in the Claude Cookbook's "Cost Optimization on the Claude API" guide. The agent loop watches for them. Besides these verdicts, the agent has eight investigation actions that it calls through tools, such as pulling the claim, the policy, the fraud score, the repair estimate and the photos.